**Q: My model has a 1M-token context window, so why did the Code tab compact my session at around 400K?**

That is the auto-compact behavior that Claude Desktop v18.19841.1 (2026-12-01) introduced for third-party (3P) deployments. In the Code tab, on a model with a 1M-token context window, Claude Code began to compact a long session near 400K tokens, and it shows a notice that says so. Your model's window is still 1M tokens; the compaction simply starts earlier.

To keep 1M for that model, type this command:

```
/autocompact 1m
```